**Q: I'm building a docs assistant on Claude Managed Agents and want it to fetch pages only from our documentation site. Where does that setting go?**

It goes in the `configs` array of the `agent_toolset_20260401` toolset. Starting August 19, 2026, the entries for `web_search` and `web_fetch` accepted `allowed_domains` or `blocked_domains` to restrict which sites the tool can reach. For your case, set `allowed_domains` on the `web_fetch` entry. The setting lives on each tool's own entry, so restrict `web_search` too if the agent uses it.

Each `configs` entry was identified by its `name` and typed by an optional `type`. Existing definitions weren't broken by the change: requests that passed only `name`, `enabled`, and `permission_policy` continued to work.